**Removing one participant's video in the Zoom Video SDK Windows example**

Taking down a single remote video follows a fixed order in the Zoom plugin's Windows rendering example: the canvas is unsubscribed before its window is destroyed. The handle given to `unSubscribeWithView` is looked up from `m_userWindows`, so it is the window the video was subscribed with. A user absent from that map causes an immediate return:

```cpp
auto it = m_userWindows.find(user);
if (it == m_userWindows.end()) {
    return;
}

HWND hwnd = it->second;
```

Once the user's entries are gone from the window map and the canvas map, `UpdateLayout()` rearranges what remains. The method is `VideoCanvasManager::UnsubscribeFromUser()`.